If a request to Claude Opus 4.8 (`claude-opus-4-8`) fails with a 400 error, one cause to check is customized sampling. Look for `temperature`, `top_p`, or `top_k` in the request: a non-default value for any of these sampling parameters triggers the error. Switching to Claude Opus 4.7 does not avoid it, since that model also returns a 400 for non-default values of the three parameters.